**Several desktop actions in a single turn**

Expect more than one action per assistant turn during computer use on the Claude API: Claude often asks for several, such as a click, some typing and a fresh screenshot. With the computer toolset (`computer_toolset_20260801`), each arrives as a separate `tool_use` block. Read `name` to learn the action, and recognize the toolset by `"toolset_name": "computer"`. Shown here without their other fields:

```json
[
  {"type": "tool_use", "name": "type", "toolset_name": "computer"},
  {"type": "tool_use", "name": "screenshot", "toolset_name": "computer"}
]
```